`event.type`, `event.name` and `event.evaluated_permission` are the fields that an orchestrator, the process reading a Claude Managed Agents session's event stream, checks before it runs a custom tool with the host's key. This TypeScript example handles a tool named `linear_graphql`, with `linear` as the host's own authenticated client:

```ts
for await (const event of stream) {
  if (event.type === 'agent.custom_tool_use' && event.name === 'linear_graphql' && event.evaluated_permission === 'allow') {
    const result = await linear.request(event.input.query, event.input.vars)
  }
}
```

The branch serves `allow` only; `ask` and `deny` need separate handling.